The complete example workflow of the mcp-builder skill, in Anthropic's anthropics/skills repository, evaluates an MCP server in four steps. First, create an XML evaluation file of `<qa_pair>` elements, each holding a question and its answer. Second, install dependencies and export `ANTHROPIC_API_KEY`. Third, run `scripts/evaluation.py` against the server. Fourth, review the report. Steps two and three look like this:

```bash
pip install -r scripts/requirements.txt
export ANTHROPIC_API_KEY=your_api_key

python scripts/evaluation.py \
  -t stdio \
  -c python \
  -a github_mcp_server.py \
  -e GITHUB_TOKEN=ghp_xxx \
  -o github_eval_report.md \
  my_evaluation.xml
```